**Python Agent SDK: how do I stop a long answer, and when is it safe to ask the next thing?**

Call `await client.interrupt()` on the `ClaudeSDKClient`. A `receive_response()` loop that is reading the response ends at the interrupted response's `ResultMessage`. Wait for that result, then send the next message with `client.query()`:

```python
async with ClaudeSDKClient() as client:
    await client.query("Write a 2,000-word essay on the history of the printing press.")
    await asyncio.sleep(3)
    await client.interrupt()
    async for message in client.receive_response():
        if isinstance(message, ResultMessage):
            print(message.subtype)

    await client.query("In one sentence, what is a prime number?")
    async for message in client.receive_response():
        print(message)
```

The first loop prints `error_during_execution`, and the second loop reads Claude's answer to the new question in the same session.